Manual and Accept edits are two permission modes in Claude Code Desktop, the Code tab of the Claude desktop app; a permission mode sets how much Claude does without asking for approval. In Manual, Claude asks before it edits files or runs commands. In Accept edits, Claude auto-accepts file edits, which makes iteration faster. Claude Code Desktop is available with a Pro, Max, Ultra, Team, or Enterprise subscription.